The Deltas view displays a message's event deltas for a Claude Managed Agents (beta) session. It is found in the Events tab of the Inspector, the side panel of the Claude Console session viewer, where the current thread's raw events are listed. The view comes with a condition: it exists for a message that streamed while the page was open. Only Developers and Admins can access the viewer.